**Quick rundown, please: gem name, install step, Ruby floor, types and HTTP layer for Anthropic's Ruby library.**

The Anthropic Ruby SDK, the library for calling the Claude API from Ruby, is published as the `anthropic` gem. Bundler adds it to your application's `Gemfile` with one command:

```bash
bundle add anthropic
```

It requires Ruby 3.2.0 or higher. Types and docstrings ship with the gem in three formats: YARD, RBS and RBI. For HTTP transport it uses `net/http` from Ruby's standard library, and it pools connections through the `connection_pool` gem. After installation, `Anthropic::Client.new` creates the client that sends requests.